Which ceiling applies when a comic-book publisher's pipeline uploads hundreds of script files ahead of its Claude Managed Agents (beta) sessions? The developer set the upload throttle to 300 a minute, reasoning that an upload creates something and must count as a Managed Agents create operation.

The Managed Agents requests-per-minute limits, set per organization, don't extend that far. They cover Agents, Sessions and Vaults (300 for creates, 600 for other operations) and Environments (60, with at most 5 concurrent). The Claude API's Files and Skills endpoints fall under the standard tier-based rate limits.

The throttle for file uploads and skill calls should be set from those tier-based limits, apart from the one guarding sessions. Files and Skills also differ in their headers: both APIs are out of beta and need no `anthropic-beta` header.